# Code review: an orchestrator that might bypass its worker

**Context.** A Python change adds a Managed Agents orchestrator (beta `managed-agents-2026-04-01`) on `claude-fable-5-1`. It should plan web research and hand all reading to one cheaper agent, `worker`, already created with `client.beta.agents.create`. The submitted block:

```python
multiagent={
    "type": "multiagent_20261001",
    "subagents": {
        "type": "enabled",
        "predefined_agents": [{"type": "agent", "id": worker.id}],
    },
}
```

**Comment 1, blocking.** Listing the worker does not make it the only destination. The `multiagent_20261001` type enables two other routes by default. Inline agents are agents that the orchestrator defines itself, and they would run on the orchestrator's model. Workflow runs have the server execute a program that the orchestrator writes to run many agents. Disable both so that every delegated task reaches the listed worker:

```python
orchestrator = client.beta.agents.create(
    name="search-orchestrator",
    model="claude-fable-5-1",
    multiagent={
        "type": "multiagent_20261001",
        "subagents": {
            "type": "enabled",
            "inline_agents": {"type": "disabled"},
            "predefined_agents": [{"type": "agent", "id": worker.id}],
        },
        "workflows": {"type": "disabled"},
    },
    system=ORCHESTRATOR_PROMPT,
    betas=["managed-agents-2026-04-01"],
)
```

**Comment 2, approved as is.** The call has no `tools` argument, which is correct. Workers take in untrusted web pages, so they are restricted to `web_search` and `web_fetch`, away from bash and the filesystem, and the agent that reads their reports holds no tools of its own. Together these limits form the team's security boundary. Delegation still works, since the server provides `create_agent`, `send_to_agent` and `list_agents` because of the `multiagent` block.

**Comment 3, requested.** `ORCHESTRATOR_PROMPT`, the system prompt string, should cover what the Claude Cookbook version covers. It should split the question into focused sub-questions, delegate each through `create_agent`, and run independent ones in parallel. It should follow up through `send_to_agent` when findings fall short, and give the same sub-question to a fresh worker after an infrastructure error such as a rate limit or timeout. It must also forbid any conclusion before every worker has reported.